**Q: Claude Code artifact counts show 0 for everyone in July 2026. Also, can I trust the total over a date range?**

The zeros come from the field's start date. In List User Activity (`GET /v1/organizations/analytics/users`, a beta Claude API endpoint for Claude Enterprise organizations using a `read:analytics` key), `claude_code_metrics.core_metrics.artifacts_created_count` is counted from 2026-08-17 and reads 0 on earlier days. A zero in July says nothing about actual use.

The range total is exact. An artifact counts once, on the day a Claude Code session first saves it. Because each creation belongs to exactly one day, the per-day counts never overlap. In date-range mode, which you request with `starting_date`, their sum is therefore the exact count of distinct creations in the window.